**Memo: planning a Fable and Mythos trial on Claude Managed Agents**

To the evaluation group: here is what to set up for the trial and what it will leave behind.

*Models.* Claude Managed Agents supports seven models across the two families we want to compare. On the Fable side they are `claude-fable-5-2`, `claude-fable-5-1`, and `claude-fable-5`. On the Mythos side they are `claude-mythos-5-2`, `claude-mythos-5-1`, `claude-mythos-5`, and `claude-mythos-preview`.

*Access.* The feature is in beta, and the beta header value is `managed-agents-2026-04-01`. It has beta status on each platform that offers it: the Claude API, Amazon Bedrock, Claude Platform on AWS, and Claude Models on Google Cloud (Anthropic managed).

*What the trial leaves behind.* Each kind of resource has its own lifetime, so plan the comparison around them.

- Session history lasts until we delete the session. We can archive finished trial sessions and still have their history.
- Sandbox state is kept for 30 days after the sandbox is created.
- Files that a session produces are deleted together with that session, so download the outputs we want to compare before deleting anything.
- The input files we upload, along with any memory stores and vaults, are not removed when a session is deleted. Assign someone to delete them separately when the trial ends.